Lukas opened a pull request before heading to a conference. Between talks he keeps refreshing it on his phone, spotting failed checks and reviewer remarks that he can't act on until he reaches a keyboard.

The Claude app for iOS and Android lets him handle this through a Claude Code cloud session, a session running on cloud infrastructure. In the session he can tell Claude to watch the pull request and fix CI failures or review comments as they arrive.

Opening the session in the app is also how he stays involved. He can check progress, answer questions that Claude has asked, or steer it in a new direction if a reviewer's comment changes his mind about the approach. His sessions are under the **Code** tab once he signs in with his claude.ai account.